**Q: AIG and Claude: what were the numbers?**

Two figures appear in Anthropic's guide "Claude for the financial industry." First, AIG used Claude inside its underwriting work and, in early rollouts, compressed review timelines by more than 5x. Second, the guide says AIG raised data accuracy from 75% to over 90%. The qualifier on the speed figure matters: the reduction of more than 5x in review timelines is described as coming from early rollouts. Both numbers are as reported in Anthropic's guide, which presents AIG as one of its real-world examples of financial firms using Claude.